After a planning meeting, Hannah's ticket for a grant-drafting feature reads "draft, review, revise until approved," and her manager has marked the design as nearly finished because it matches a known pattern. Nothing runs yet.

The ticket describes evaluator-optimizer, a workflow pattern for apps built with the Claude API: a producer creates output, a grader evaluates it against criteria, and feedback returns to the producer until the grader accepts. Workflow patterns like this are repeatable recipes for implementing features, and they have worked well for other engineers, which makes them worth understanding and applying. Identifying a pattern does nothing on its own, however. Hannah still has to write the actual code: the step that produces the draft, the step that grades it, and the loop that carries feedback back to the producer.